Keeping requests from ZDR-eligible customers apart from requests by ineligible customers takes a dedicated workspace per group on three platforms: Claude Models on Google Cloud (Anthropic managed), Claude Platform on AWS, and the Claude API. ZDR stands for zero data retention. Creating these workspaces is an organization admin's job. Neither group goes in the Default Workspace, which on the Claude API any user can use as long as their organization role permits API access.